**Q: Have any outside companies contributed to the Claude for Legal artifact gallery?**

Yes. Anthropic's changelog says that legal tech companies and law firms have built artifacts for the Claude for Legal gallery too, and it names Harvey Intake as one of those artifacts. Artifacts are interactive tools, such as trackers and dashboards, for specific legal tasks. The contributions from legal tech companies and law firms sit in the gallery alongside artifacts such as Cite check, Matter board and Playbook deviation board. Nonprofit and public interest organizations contributed as well, building five of the gallery's nine access-to-justice artifacts.